**Why a triggered run prompts before touching an artifact**

How a run begins decides whether it can change an artifact unprompted. Only the schedule and **Run now** qualify when a Claude Code cloud scheduled task (a research preview feature) is in Accept edits mode. If a deploy script calls the task's endpoint, or a new pull request sets off the run, Claude will request approval for the publish or be unable to carry it out. Those two starting methods are the API trigger and the GitHub trigger. Auto mode runs aren't subject to this Accept edits rule.